**Is there a toggle to leave Anthropic Human Review on in an EFS workspace?**

There isn't. Under Enterprise Frontier Safeguards (EFS), the beta Zero Data Retention option for eligible organizations using Claude's most capable models, Anthropic Human Review is always off.

The detection side is still Anthropic's: it runs automated safety monitoring, and the flagged cases that the monitoring finds are called Safety Cases. The human side belongs to you. People at your organization review those Safety Cases, and reviewers at Anthropic do not. So adopting EFS means having your own team ready to look at whatever the automated monitoring flags.